**Opus 5.6 is the model our evals picked, and we deploy through Microsoft Foundry. Does the hosting choice matter if we want it to reason adaptively?**

It matters. Microsoft Foundry offers Claude in two hosting options, and Claude Opus 5.6 is listed for adaptive thinking only on Microsoft Foundry (hosted on Anthropic). Adaptive thinking is the mode in which Claude determines, request by request, whether to think and for how long. For the Messages API, Microsoft Foundry (hosted on Azure) names three Opus models: Claude Opus 5.5, Claude Opus 5, and Claude Opus 4.8. If your deployment has to stay Azure-hosted, Claude Opus 5.5 is the highest-numbered Opus on that list. To keep Claude Opus 5.6, plan for the Anthropic-hosted option.